**Q: List deployments in Go? Need the call and return type.**

The call is `client.Beta.Deployments.List`, a beta method in the Anthropic Go SDK (anthropic-sdk-go). It takes a context and an `anthropic.BetaDeploymentListParams` value, with no positional ID, and it sends `GET /v1/deployments`.

```go
page, err := client.Beta.Deployments.List(ctx, anthropic.BetaDeploymentListParams{})
if err != nil {
	return err
}
```

The return type is `*pagination.PageCursor[anthropic.BetaManagedAgentsDeployment]` plus an error. You receive a cursor-paginated page rather than a plain Go slice, so declare your variables and function signatures with that page type. Its elements are `anthropic.BetaManagedAgentsDeployment`, the type that `client.Beta.Deployments.Get` returns a pointer to.